**SkeletonDemo and the raw data examples**

SkeletonDemo is a minimal join-meeting example, and the partner-built Zoom plugin's Windows Meeting SDK skill marks it as the place to start. The skill also lists five raw data examples for the Zoom Meeting SDK for Windows. GetVideoRawData and GetAudioRawData subscribe to raw video and raw audio streams. SendVideoRawData sends custom video as a virtual camera, SendAudioRawData sends custom audio as a virtual mic, and GetShareRawData captures screen share content.